An interoperable grouping convention that works across Model Context Protocol servers and clients is the long-term success criterion of the Progressive Disclosure Working Group. Two milestones come earlier. The medium-term one is a clear recommendation choosing among a convention, a protocol extension, or the two together. The short-term one is reaching documented consensus on requirements along with evaluating the approaches that already exist.